**Q: My understanding is that Claude Code forgets everything between sessions unless I write it down myself. Is that still right?**

No. Claude Code has a built-in memory system, and its auto-memory feature automatically saves preferences, corrections, and patterns between sessions. You don't have to write those memories by hand. To configure the memory system, run the `/memory` command:

```
/memory
```

The files you may be thinking of are the `CLAUDE.md` files: the user-level `~/.claude/CLAUDE.md` and the project-level `./CLAUDE.md`. Those are still maintained by hand, and auto-memory is separate from both of them.